**Effort sweep on the Claude API: interleave the settings per request, or run them in blocks?**

Run them in blocks. Finish every sample request at one value of `output_config.effort` before starting the next value, and send the requests in a stable order each time. That keeps prompt cache reads comparable from one setting to another, so cost differences are more likely to come from effort than from caching.

Afterwards, compare the cache meters, meaning the cache usage recorded for each setting. When they still differ materially, state that in your results and give more weight to output-side cost when deciding which effort level is cheaper.